Before approving a dependency bump, a tech lead at an edtech startup has to work out which Ruby library release lines up with each of the newer models her teams are requesting. One team also wants quicker responses from its Opus model.

The Anthropic Ruby SDK (anthropic-sdk-ruby) added these in early 2026:

- Version 1.18.0 (2026-02-05) brought Claude Opus 4.6 and adaptive thinking.
- Version 1.19.0 (2026-02-07) enabled fast mode for `claude-opus-4-6`.
- Version 1.20.0 (2026-02-17) released `claude-sonnet-4-6`.
- Version 1.29.0 (2026-04-07) added support for `claude-mythos-preview`.

The team that wants fast mode on Claude Opus 4.6 needs 1.19.0, because 1.18.0 introduced the model two days before fast mode was enabled. A single upgrade to 1.29.0 reaches past all four releases.